**Q: So I've got a file in Google Drive and I want my code to share it with a teammate, maybe change their access later, and eventually take it away. Which calls do that?**

Sharing works through permissions. Per the Google Drive API v3 reference in the google-drive-api skill of Anthropic's claude-tag-plugins repository, `POST /files/{fileId}/permissions` creates one, with a body shaped `{type, role, emailAddress | domain}`. It accepts the params `sendNotificationEmail`, `emailMessage`, `transferOwnership`, `moveToNewOwnersRoot` and `supportsAllDrives`.

```json
{"type": "user", "role": "writer", "emailAddress": "user@example.com"}
```

An existing permission lives at `/files/{fileId}/permissions/{permissionId}`. `GET` reads it, `PATCH` with a body of `{role}` changes the role, and `DELETE` revokes it. The `removeExpiration` param clears an expiry.